**Project repositories in Claude Code Projects**

A project repository is a repository added to a Claude Code project, the ongoing conversation in which Claude runs tasks as parallel threads. Projects are in public beta on Pro, Max, Ultra, Team, and Enterprise plans. Once a repository is added, every cloud thread from then on clones it and starts with its code and its `CLAUDE.md` loaded, whether or not the task touches that repository. There are three ways to add one: the **New project** dialog, **Project settings > Environment**, or a request to Claude in the project conversation.